`anthropic` is the crate name of the Anthropic Rust SDK, and Cargo, Rust's package manager, adds it to a project with one command:

```bash
cargo add anthropic
```

The library gives Rust applications access to the Claude API. Its calls are async, and each request and each response has its own Rust type. The SDK is in beta, which means minor releases ahead of version 1.0 can bring breaking changes.